Tokens scoped `org:admin` are short-lived credentials for a Claude Console organization, and they cover ground that a Console Admin API key doesn't. Managing service accounts and federation is possible only with such a token. Sensitive actions, of which inviting members is one example, are also limited to tokens by default. Both credentials otherwise reach the whole organization, so these differences help decide between them.